**Q: How should I organize the Python code for a Claude support chatbot so that API calls aren't tangled up with the UI?**

Anthropic's Claude customer support guide puts all Anthropic SDK interactions in a `ChatBot` class in `chatbot.py`. The class has two main methods: `generate_message` calls the Claude API, and `process_user_input` handles each incoming user input. Setup looks like this:

```python
from anthropic import Anthropic
from dotenv import load_dotenv

load_dotenv()


class ChatBot:
    def __init__(self, session_state):
        self.anthropic = Anthropic()
        self.session_state = session_state
```

`load_dotenv()` runs first, and the constructor then creates the `Anthropic()` client. Conversation history lives in `session_state.messages`, on the object that the caller passes in; the example's Streamlit app passes `st.session_state`. The `process_user_input` method appends the user's turn to that list and sends the whole list to `generate_message`.